# Troubleshooting Claude Code plugins: missing or oddly named components

After each fix below, run `/reload-plugins` or start a new session so that Claude Code loads the change. The manifest mentioned here is the plugin's `.claude-plugin/plugin.json`.

**Claude seems unaware of the plugin's `CLAUDE.md`.**
A `CLAUDE.md` at the root of a plugin is not loaded. `claude plugin validate` flags it with `CLAUDE.md at the plugin root is not loaded as project context`. Rewrite the instructions as a skill, which is a `SKILL.md` file with a `description` telling Claude when to use it.

**A skill installed from a marketplace has a strange name.**
This affects plugins whose one skill is a `SKILL.md` at the plugin root. That layout loads as a single skill when there is no `skills/` directory and no `skills` manifest key. If the frontmatter lacks `name`, a marketplace install takes the skill's name from its cache directory rather than from the plugin. Add `name` to the frontmatter.

**Agents or commands vanished after a manifest edit.**
Look for an `agents` or `commands` key. Each one replaces the scan of its default folder, `agents/` or `commands/`. The `skills` key is the contrast: its directories are scanned in addition to `skills/`.

**An `@agent-` mention doesn't match the subagent.**
A plugin agent, a separate assistant defined by a Markdown file under `agents/`, is named `<plugin>:<name>`. The `<name>` part is read from the frontmatter `name` field, and the file name is used when that field is absent. Include the plugin prefix in the mention, which has the form `@agent-<plugin>:<name>`. For an agent with `name: security-reviewer` in `my-plugin`, type `@agent-my-plugin:security-reviewer`.